**Claude Security GitHub Action: actions to allow in a restricted organization**

The Claude Security GitHub Action, which runs the Claude Security plugin for Claude Code in CI, has an extra prerequisite that applies only if the GitHub organization allows only listed actions. In that case three further actions must also be allowed: `anthropics/claude-code-action`, `oven-sh/setup-bun` and `actions/upload-artifact`.